**Browser use shares computer use's screenshot rule**

The browser use tool is treated the same way as computer use in Claude API prompt caching: whether screenshots are present affects the messages cache. The underlying rule is that toggling images present or absent invalidates that cache. Messages form the last level of the `tools` → `system` → `messages` prefix, so this invalidation is limited to the messages level. Browser use has one other caching consideration, also shared with computer use, which is that `cache_control` belongs on the toolset entry itself rather than in a member's `configs` entry.